During a week-long refactor of a large monorepo, Oksana got into the habit of restarting Claude Code every so often. A session that had handed off a couple of hundred small jobs to helper agents would refuse to start another one.

That habit is unnecessary from Claude Code 2.1.224 onward. Those helpers are subagents, and earlier versions capped their spawns at 200 per session. The August 7, 2026 release removed the cap, so long-running sessions stopped refusing new agents on that basis.

Other limits remained in place: the concurrency limit and the depth limit still applied. Oksana can keep a single session going past 200 subagent spawns once `claude --version` reports 2.1.224 or later, but she should still expect bounds on how many run at once and how deep they go.